Seeing exactly what was sent to the Resend API, and exactly what came back, is possible through Resend's API request logs, which include complete request and response bodies. An AI agent can list these logs and inspect them. The feature that allows this appears under "Logs" in the Claude marketplace listing for the Resend connector, Resend's MCP server.